Lucía builds dashboards for an education nonprofit and is designing a small panel that shows whether the last key test passed and, if not, why. She needs to know what the test result contains. On the Claude API, the beta call `POST /v1/organizations/external_keys/{external_key_id}/validate` yields an `ExternalKeyValidateResponse`, the result of a validation roundtrip against the customer's KMS (key management service). It has three fields. The `type` is `"external_key_validation"`. The `status` is `"success"` when the encrypt/decrypt roundtrip succeeded, or `"failure"` when it failed or timed out. The `error` field holds the error message when status is `failure` and is null otherwise. A passing result looks like this:

```json
{"type": "external_key_validation", "error": null, "status": "success"}
```

Her panel should display `error` only on failure, since it is null on success.